A literacy nonprofit has one grant writer, Amal. This quarter he needs new funding prospects, and he also owes a current funder a report. He would like Claude's help with both, but he expects drafts that sound nothing like his organization and that ignore its records.

The workflow "Find funders and report on grants with Claude for Nonprofits" on Claude Academy addresses both tasks and begins with preparation. The user first creates two things: a map of where the organization's records are kept, and a voice guide. After that groundwork, the workflow follows a nonprofit as it finds funders and drafts a grant report. Amal can build his own map and voice guide, then go through the same sequence for his prospects and his report. The workflow is in the Claude for nonprofits collection, under "See Claude for Nonprofits in action".